**The `Peer address` row in `/status`**

Running `/status` in a Claude Code session displays a row labeled `Peer address`. It shows that session's address for cross-session messages, which are messages Claude sends between your sessions on one machine. When an error mentions an address or socket path such as `uds:/tmp/cc-socks/13605.sock`, run `/status` in each session and compare the value in this row to learn which session the address belongs to.